A code review of a Claude API beta request written in Rust should confirm that every beta field has a matching header. The `anthropic` crate (a beta SDK) adds no header when such a field is set, so each feature needs its own name supplied. Server-side refusal fallbacks, set with `.fallbacks(...)`, go with `server-side-fallback-2026-07-01`, and compaction goes with `compact-2026-01-12`. The method that attaches the name to the params is `add_beta()`.

```rust
let params = params
    .add_beta("server-side-fallback-2026-07-01")
    .fallbacks(BetaFallbacksParam::Default);
```